**Claude found a message from a Slack channel we never added it to. I thought it could only see channels it's in?**

That's the default behavior in Claude Tag. Workspace search spans public channels across the whole Slack workspace, whether or not Claude has been added to them.

The **Channels Claude can search** setting controls this, with two values. **All public channels**, the default, finds messages in the workspace's public channels, including those Claude hasn't joined. **Only channels Claude is in** narrows search to public channels Claude has been added to. An Owner of your Claude organization can switch it. Private channels stay outside workspace search under both values, and search isn't available at all in a channel that includes a guest.